A home-renovation estimator looks up material prices through a series of tool calls. The product designer wants customers to see brief status notes during the wait, but finds summaries of the model's reasoning too cluttered for the screen.

On Claude Sonnet 5.6, the `"updates"` value of `display` matches that goal. Progress updates are the notes that the model writes between tool calls. With `display` set to `"updates"` in the thinking configuration, the Messages API returns only a summary of each one. The `thinking` field of the request looks like this:

```json
{"type": "adaptive", "display": "updates"}
```

This option is in beta: the request must carry the `thinking-display-updates-2026-08-18` beta header. The app then shows `text` blocks and non-empty `thinking` blocks in the order received. The other value, `"summarized"`, would add reasoning summaries, which this designer doesn't want.